# Getting more output tokens per second

For high output-tokens-per-second inference, a Claude API request selects fast mode. The choice is between two values, `"fast"` and `"standard"`, and it is made in the `speed` parameter, which is optional and is also accepted by the beta `POST /v1/messages/count_tokens` endpoint. Setting the value is not always enough: with certain models, a request for `"fast"` must also carry the beta header shown here.

```
anthropic-beta: fast-mode-2026-02-01
```

```json
{"speed": "fast"}
```